A community forum with a Claude-powered writing helper shows moderators one badge per member. The developer wrote code that walks through each user profile's open actions to pick the badge, and it shows "all clear" for anything unfamiliar.

The Claude API already provides the summary. A user profile's `enforcement_status` condenses its open enforcement actions into one value:

- `banned` while a ban is open
- `restricted` while any other action is open
- `unrestricted` when none is open

Treat any other value as `restricted`, which reverses the developer's default. In Python:

```python
def badge(enforcement_status):
    if enforcement_status in ("banned", "unrestricted"):
        return enforcement_status
    return "restricted"
```

A missing field is a separate problem. Responses omit `enforcement_status` when the `anthropic-beta` header has `user-profiles-2026-09-04` or an earlier user profiles beta, and removing that beta restores it.